**`manifestSha256` in `allowedPluginMarketplaces`**

`manifestSha256` is a string field for entries with `source` set to `url` in `allowedPluginMarketplaces`, the key that lists plugin marketplaces in Claude Desktop on 3P (third-party deployments). It gives the SHA-256 of the `marketplace.json` to accept, and any other file is refused. Public hosts need it for plugins to install automatically.

```json
{
  "source": "url",
  "url": "https://example.com/marketplace.json",
  "manifestSha256": "<SHA-256 of marketplace.json>",
  "installationPreference": "required"
}
```